Anthropic's Detection Platform Engineering team asked what was draining its energy before it built CLUE (Claude Looks Up Evidence), its detection and response platform. It found three drains. Alert triage could eat up hours before analysts knew whether a threat was real. Manual correlation across disconnected systems slowed everything down. Constant context-switching between query languages and interfaces added cognitive overhead. Anthropic's article on the team describes the familiar pattern of an analyst jumping between five or six tools, and says that for most teams simple investigations take hours while complex ones can stretch across days.